# Closing checklist after an Entra ID SSO/SCIM email fix for Claude

Work through this list once the SCIM attribute mapping in Microsoft Entra ID is corrected and the full sync has finished. It applies to Claude Enterprise plans and Console organizations that use SCIM provisioning with single sign-on (SSO).

**Verify**
- [ ] For a sample of people, the email in the provisioning log has the same format that SSO sends.
- [ ] An affected person clears browser cookies for claude.ai, logs in through SSO, and arrives directly in the organization's workspace.
- [ ] Anyone whose Claude Code authentication failed re-runs `claude auth login --sso` (`claude auth login --console --sso` for a Console organization) and confirms that the email matches their provisioned seat.

**Clean up**
- [ ] Ghost accounts, meaning seats provisioned with the wrong email, are reported to Claude Support for deprovisioning. If they hold all contracted seats, new logins keep failing with an out-of-seats error.
- [ ] After ghost accounts are removed, affected people are re-invited or re-provisioned where needed.
- [ ] Rogue free personal accounts, possible if organization creation was unrestricted before the fix, are reported to Support for removal.
- [ ] "Restrict organization creation" is enabled in Identity and access settings, so blocked people see a clear error instead of landing on a personal account.

**Escalate**
When emails are updated but someone still can't log in, look first for rogue free orgs or ghost accounts. Besides cleanup, Support is the route when the attributes appear identical but access fails, when you need the email that Claude recorded during SCIM provisioning confirmed, or when out-of-seats errors occur despite available contracted seats. Send the organization's domain, the affected person's email, and attribute mapping screenshots.